Safety Case summaries and Transcripts have a short life in a customer-owned storage bucket, the Amazon S3 bucket in your own AWS account that holds a Claude workspace's Sealed Safety Data under Enterprise Frontier Safeguards (EFS, in beta). The lifecycle rules that the setup file installs expire both kinds of file once 28 days have passed. Their earlier versions are deleted 3 days after that.